The `output-300k-2026-03-24` beta header raises the output ceiling to 300K tokens for requests sent through the Message Batches API on Claude Platform. Claude Haiku 5.5 supports it, going beyond the 128K limit it has on the synchronous Messages API. The other models that support the header are Claude Opus 5.5, Claude Opus 5, Claude Sonnet 5.5, Claude Sonnet 5, Claude Opus 4.8, Claude Opus 4.7, Claude Opus 4.6, and Claude Sonnet 4.6.